`GetAccountPrograms` lets an IAM principal see what Anthropic has approved for your organization on Claude Platform on AWS. A custom policy for Enterprise Frontier Safeguards setup (beta) allows it on `Resource: "*"` alongside the storage actions and three more `aws-external-anthropic` actions. `GetAccountWorkspacePolicy` shows the organization's policy for new workspaces, `UpdateAccountWorkspacePolicy` changes that policy, and `UpdateComplianceSettings` changes the Compliance API setting.